**Q: I'm designing tools for an insurance claims agent on the Claude API, first time doing this. Any rules of thumb so tool results don't flood the context?**

Two design habits help. First, prefer narrow accessors over broad data dumps:

```text
get_policy(claim_id)     # preferred: the policy for one claim
get_all_policies()       # avoid: returns everything
```

A tool result becomes input tokens, so a tool that returns every policy makes you pay for records the task never touches. Second, when a tool has to return a list, give it `limit`, `fields` and `date_range` parameters so a call can request fewer rows, fewer columns or a shorter period. Narrower tools can mean extra discovery turns, so validate cost per completed task against your eval.